`docker build` creates a Claude Enterprise MCP tunnel image that includes your forward proxy's CA certificate, and `docker push` sends it to your registry. Pass the verified digest in the `IMAGE` build argument, which the Dockerfile reads in `FROM ${IMAGE}`. Replace `linux/amd64` with the platform of your nodes or host, `registry.example.corp` with your registry, and `<chart-version>-1` with a new tag for each build:

```bash
docker build --platform linux/amd64 --build-arg IMAGE=us-docker.pkg.dev/anthropic-public-registry/images/tunnel-gateway@<gateway-digest> \
  -t registry.example.corp/tunnel-gateway:<chart-version>-1 . &&
  docker push registry.example.corp/tunnel-gateway:<chart-version>-1
```